It is Friday afternoon, and a computational chemist has blocked out time to think about his project as a whole. He sits at the same desk with the same code open and does not know where to start.

The Decision Tree Navigation skill in Anthropic's bio-research plugin provides a weekly protocol for this Level 2 work, its term for strategic evaluation as opposed to Level 1 hands-on work. It recommends 1-2 hours, and the protocol has six steps:

1. Clear your head (walk, coffee, change of scene).
2. Review what happened this week.
3. Ask: What did we learn?
4. Ask: What should happen next?
5. Update the decision tree, the map of the project's branch points.
6. Plan next week's Level 1 work.

The skill holds that the two levels cannot be done simultaneously, so the chemist's first step is to clear his head, for instance with a walk.